# Lecture notes: what a Managed Agents session is built from

Creating a session in the Claude Managed Agents beta takes two references: an agent and an environment. The environment answers the question of where the agent runs, since it defines the sandbox configuration. In Python, with `client` and `agent` already in hand:

```python
environment = client.beta.environments.create(
    name="python-dev",
    config={
        "type": "cloud",
        "networking": {"type": "limited", "allow_package_managers": True},
    },
)
session = client.beta.sessions.create(agent=agent.id, environment_id=environment.id)
```

Note that `environment_id` takes the ID string, and that `name` ought to be descriptive and unique so that environments can be told apart.

**Reuse and isolation.** The first call is made once; the second is repeated whenever a session starts. Several sessions may point at one environment, and the platform gives each its own isolated sandbox in the form of a fresh Linux container.

**Lifetime of the record.** Sessions hold state. Their transcripts persist until you delete them, and the feature is not eligible for zero data retention (ZDR), apart from self-hosted Managed Agents under Legacy ZDR.

**Supported models.** Twenty model IDs work with the feature.

- With a 5 in the first version position: `claude-fable-5-2`, `claude-mythos-5-2`, `claude-fable-5-1`, `claude-mythos-5-1`, `claude-fable-5`, `claude-mythos-5`, `claude-opus-5-6`, `claude-opus-5-5`, `claude-opus-5`, `claude-sonnet-5-6`, `claude-sonnet-5-5`, `claude-sonnet-5`, `claude-haiku-5-5`.
- With a 4: `claude-opus-4-8`, `claude-opus-4-7`, `claude-opus-4-6`, `claude-sonnet-4-6`, `claude-opus-4-5-20251101`, `claude-haiku-4-5-20251001`.
- Without a number: `claude-mythos-preview`.